Fanning out fifty Claude API calls over one shared set of instructions works best in two stages: send a single call, wait for its response, then release the other forty-nine. The reason is timing, since nothing is readable from the cache until that first response has begun. The stored prefix has a 5-minute lifetime by default, and setting the 1-hour duration gives it a longer one. In prompt caching this stored prefix is a cache entry, and `ephemeral` is its sole supported type.